**Applying for Defense Access with a constrained product application**

Data retention is mandatory, not optional, in connection with the constrained product applications now being taken for Defense Access. Anthropic reported in its changelog for Claude that these applications are being accepted and named that retention condition with them. The program that accepts the Defense Access applications is the Cyber Verification Program, known as CVP.